**40,000, 150,000, and 200,000 characters in Claude Code**

A session with a 200K context window allows 40,000 characters. A 1M context window raises the allowance to 200,000 characters on Claude Opus 4.6 and Claude Sonnet 4.6, while later models with a 1M window get 150,000. These numbers are Claude Code's per-file size limit for instruction files that load on demand, in effect from v2.1.309. When a subdirectory `CLAUDE.md` or path-scoped rules file exceeds its number, only the beginning is passed to Claude.